A data journalist starts a lead-and-helpers agent run in a notebook cell and stares at a blank output, unsure whether anything is happening. Later, for a scheduled batch, she wants the opposite: no status chatter at all.

One setting covers both in the Python Claude Cookbook notebook "Multi-agent teams under latency pressure and budgets" (September 18, 2026). Inside `run_team`, a background task called `report_progress` prints a line every `PROGRESS_EVERY` seconds:

```python
async def report_progress() -> None:
    while PROGRESS_EVERY:  # None or 0 turns the progress lines off
        await asyncio.sleep(PROGRESS_EVERY)
        running = sum(s in ("active", "waiting") for s in hub.status.values())
        print(
            f"[{round(clock.elapsed):>5}s] {running} agent(s) running, "
            f"{total_calls(hub)} tool calls"
        )
```

Each line gives the team's elapsed seconds, the number of agents whose status is "active" or "waiting", and the total task-tool calls so far. For the quiet batch, she sets `PROGRESS_EVERY` to `None` or `0`.